**Worked example: a car buyer's conversation on Vambe**

This illustration uses only capabilities that the Claude Platform case study on Vambe, a Chilean conversational AI startup, describes.

**The starting problem.** The case study describes mid-sized Latin American businesses whose sales teams lose entire days to repetitive questions about hours, stock and prices rather than closing deals. Top-tier enterprise automation costs too much and is too complex for such businesses, and basic software cannot keep up with their growth.

**First contact.** Suppose a prospective buyer messages a dealership on WhatsApp. Dealerships use Vambe's Claude-powered agents there to qualify leads and to guide customers through vehicle selection, financing options and test-drive scheduling.

**Three days later.** The buyer writes again. Vambe co-founder Diego Chahuán said, without naming a model version: "Claude could pick up a conversation from three days ago and remember what was discussed, what prices were quoted, what objections came up. This meant fewer lost deals."

**The same platform elsewhere.** Healthcare clinics use the agents for scheduling, reminders and follow-ups, and some reduced no-shows by up to 60%. Retail and e-commerce businesses use them for personalized recommendations and real-time order help. Educational institutions use them for program discovery, enrollment and financial aid queries.

**What was still ahead.** Voice interactions for phone-based sales were something Vambe was exploring at the time of the case study. It was also exploring predictive customer insights and agentic workflows coordinating customer-facing and internal operations, while its immediate focus was Brazil, Latin America's largest market.